"Cowork Workshop: Foundations", Anthropic's on-demand introduction to Cowork, lists four things involved in handing Cowork its first task. They are installing the desktop app, pointing Claude at a working folder, connecting your tools, and delegating a piece of work end-to-end. Cowork is the mode of Claude that Anthropic describes as going beyond chat to delegate real, multi-step work.